The Claude API's beta Update Bundle Credential endpoint, which changes a Claude Tag Bundle credential, puts specific codes in `error.details.error_code` of the response body.

With HTTP status 403:

- `api_key_scope_missing`
- `claude_tag_writes_not_enabled`
- `compliance_configuration_restricted`
- `organization_level_scoped_api_key_required`
- `remote_sessions_not_enabled`

With HTTP status 409:

- `credential_already_exists`
- `credential_host_in_use`
- `slack_channel_set_up_settings_conflict`

The general HTTP errors can also be returned.